The head of a small research institute wants staff to ask Claude about documents and mail but never have it send or edit anything. So far her approach is a pinned message asking people not to request changes.

On Team and Enterprise plans, the Microsoft 365 connector can enforce this. Its write tools are the ones that let Claude change content for members, such as sending email or editing files. An Owner goes to **Organization settings > Connectors**, opens the menu in the **Microsoft 365** row, selects **See details** (then **Tools** or **Configuration** if there are tabs), and sets every write tool to **Blocked**, which stops Claude from using it through this connector for any member. Keeping Claude read-only also means blocking any write tools added later, so she should revisit the list.